**Q: As an estimator, how would I trace a modeled feature back to the drawing, and how do I know the model's size is right?**

The path C2 build (model made from the drawing) in Claude for Manufacturing's `rfq-to-quote` skill covers both. Features are modeled prismatic first: sketch, extrude, hole or cut, fillet, chamfer. Each feature row carries its dimension, its tolerance as read, its `reading_basis`, and the view and zone where it appears, which lets you find it on the drawing.

For size, Claude reads back the bodies, bounding box and volume, then checks them against a hand calculation from the drawing's dimensions. Both the read-back and the hand calculation are recorded in `model_checks`.